**When a high pass rate overstates an Agent Skill**

A with-skill pass rate can look strong and still exaggerate how much an Agent Skill helps. The inflation comes from checks the model satisfies on its own. To find them, compare graded results from the with-skill runs against the without-skill runs after aggregating the benchmark, and look for assertions (verifiable pass/fail statements about the output) marked PASS on both sides every time. These are the assertions that always pass in both configurations, and the fix is to drop them or put different checks in their place.